# Decision Guide: Which File Does This Belong In? (skill-creator)

The skill-creator skill in anthropics/claude-plugins-official tells Claude where different pieces of a skill and its tests go.

**If you are writing instructions in SKILL.md,** the skill's main file, prefer the imperative form. When the output needs a fixed shape, you can state a template directly, for instance "ALWAYS use this exact template:" followed by the headings. Examples are useful too and can be formatted as Input/Output pairs, with some deviation if the examples themselves contain "Input" and "Output".

**If SKILL.md is nearing 500 lines,** add another layer of hierarchy and point clearly to where the model should go next, since the advice is to stay under that length. Each file referenced from SKILL.md should come with guidance on when to read it.

**If a reference file exceeds 300 lines,** give it a table of contents.

**If you have test cases,** save them to `evals/evals.json`. It has a `skill_name` and an `evals` array, and each entry holds `id`, `prompt`, `expected_output` and `files`. Leave assertions (checks on the outputs) out at first; they are drafted while the runs are underway. `references/schemas.md` has the full schema with the `assertions` field.

**If you are setting up an individual test case's directory,** write an `eval_metadata.json` for it:

```json
{
  "eval_id": 0,
  "eval_name": "descriptive-name-here",
  "prompt": "The user's task prompt",
  "assertions": []
}
```

An empty `assertions` list is acceptable for now. Choose a name that describes what the eval tests rather than a bare "eval-0", and name the directory the same way.

**If a new iteration uses new or changed prompts,** create `eval_metadata.json` again for each new eval directory. Do not assume the files carry over from earlier iterations.